**Q: I remember fallback credit being an Opus-only thing. We're adding Fable and Mythos models, so are those out?**

They're in. Fallback credit, the Claude Platform beta (header `fallback-credit-2026-07-01`) that lets a refused request be retried on another model without paying to cache the conversation twice, lists ten supported models in four families:

- **Fable:** `claude-fable-5-2`, `claude-fable-5-1`, `claude-fable-5`
- **Mythos:** `claude-mythos-5-2`, `claude-mythos-5-1`
- **Opus:** `claude-opus-5-6`, `claude-opus-5-5`, `claude-opus-5`
- **Sonnet:** `claude-sonnet-5-6`, `claude-sonnet-5-5`

Fable and Opus have three entries each, while Mythos and Sonnet have two. Whichever you use, a refusal includes a credit token only when its request was sent with the beta.